**XML tags are plain text**

XML tags, the angle-bracket labels that show Claude what each part of a prompt is, are plain text. A developer building on Claude Platform types them directly into the prompt string in the app's code, alongside the rest of the wording. In Python, for instance, the tags sit inside the string itself:

```python
prompt = f"""<new_policy>
{new_policy}
</new_policy>"""
```

Here `new_policy` is a variable holding the text of a shop's new returns policy.